`medium` and `low` are the effort levels to start with when Claude Sonnet 5.5 powers chat or other latency-sensitive work. Effort controls how much the model thinks, and a higher level means a longer wait before the reply begins. Move up from these levels if quality needs it. Effort is also the dependable tool for cutting thinking: lower the level, because a system prompt that asks Claude Sonnet 5.5 to think less doesn't reliably have that result.